**Briefing for Team and Enterprise organizations: faster file saving from Claude to SharePoint and OneDrive**

*Who can use it?* Anthropic has made faster file saving generally available, with two conditions attached. An organization has to be on a Claude Team or Enterprise plan, and it has to be eligible. Team and Enterprise are the two account types that the Claude changelog names for this update.

*Which destinations does it cover?* The update concerns the files that Claude saves to SharePoint and to OneDrive.

*Why do saves take less time?* According to Anthropic's changelog, the Claude app can now provide the contents of the file during a save. Claude is no longer required to type all of those contents out itself, and so the save completes sooner. For example, when someone at an eligible organization on an Enterprise plan asks Claude to save a file to OneDrive, the app can supply what the file contains in place of Claude writing it all out.

*Does the faster method bypass the connector?* It does not. The connector is what links Claude with SharePoint and OneDrive, and it has write tools, the tools that handle saving. Even when the Claude app supplies a file's contents, the save continues to pass through those write tools. In the OneDrive example, the contents come from the app, and the save itself still goes by way of the connector.